**The proportional cut in Claude's budget-loss scenario**

A proportional cut reduces every budget category by the same share. It is what Claude draws first in chat for a scenario in which funding is lost, and it is a starting point rather than a recommendation. The user is the one who knows which categories have slack and which are mostly fixed costs. If the scenario's one-liner, the one-sentence read on what it means, doesn't match where the user expects the pain to land, telling Claude brings the next version closer to what they would present.